**Scope of a wait's time limit**

The time limit on a wait call, Claude's use of the `wait` tool with async tools on the Claude API, covers that one wait and no more. After it passes and you answer, Claude is free to call `wait` again. The limit therefore doesn't abandon work that never completes: for that, end the async call itself. Length has a cost as well, because a wait that goes past the cache's lifetime loses the cache.